Support leads at a pet-food subscription business want to sign in to the console on the company's self-hosted Claude Managed Agents server with their work accounts. The administrator assumes this means filing a request for a second application in the identity provider.

The console on the server signs people in through the application registered for terminal login. That is the native ("public") application, with no client secret and the authorization code grant with PKCE, that was added to the provider's issuer entry under `auth.issuers`:

```yaml
login_client_id: 0oa1b2c3d4e5f6g7h8i9
login_scopes: [openid, cma-server.access]
```

If terminal login isn't configured yet, registering this application is therefore needed for the console too. Having it in place isn't the whole job: console sign-in has its own setup, which the administrator still has to finish.